A newsroom's IT lead runs into two surprises. A host he blocked for the whole Slack workspace is reachable from one channel, and after he allowed a publishing host by name, `POST` requests to it stopped working.

Both fit how Bundle Domains work in the beta Claude Tag API. A Bundle Domain allows or blocks requests in sessions that can use a Bundle, and is created with:

```
POST /v1/organizations/claude_tag/bundles/{bundle_id}/domains
```

A block is not final, because a Bundle attached closer to the channel can override it. He should check the Bundles attached to that channel.

As for the publishing host, allowing a named host covers just `GET`, `HEAD` and `OPTIONS` by default. It also stops other methods that only the environment had allowed. If the environment alone was permitting `POST`, his new rule ended that.